Two plugins in Ingrid's catalog don't live in git or on a package registry. As release manager for a hardware company, she has one plugin that the build system publishes as a zip file on a web server, and another that an internal tool places in a folder on each engineer's laptop.

Claude Code has a plugin source type for each case, set in the plugin's entry in `marketplace.json`. The `archive` type fetches a zip archive over HTTPS and has the fields `url` and `sha256`:

```json
{
  "name": "firmware-docs",
  "source": { "source": "archive", "url": "https://builds.example.com/firmware-docs.zip" }
}
```

The `command` type, with the fields `command`, `timeout`, and `mode`, uses the directory printed by a command. Claude Code runs that command on the user's machine, so it must print a directory path there.